`session_thread_id` on a `user.interrupt` event narrows the interrupt to a single thread of a Claude Managed Agents (beta) session. When the ID is that of the advisor thread, the thread in which an advisor model prepares mid-turn guidance for the primary thread, only the consultation is abandoned. The agent's turn does not fail. It receives a generic notice and carries on, exactly as it would if the consultation had failed without any intervention from the client.